**How to review a draft protocol from the pharmacy's side**

The clinical-trial-protocol skill in Anthropic's anthropics/healthcare repository produces preliminary protocols that require professional consultation. A reviewer can compare Sections 6.3 and 6.4 of a draft with what the skill asks Claude to include.

1. **Check storage.** Look for a stated temperature range (the skill's examples are frozen -20°C, 2-8°C and room temperature 20-25°C), humidity, light protection and location. Confirm shelf life, beyond-use dating after reconstitution and the stability data behind them.
2. **Check time limits.** The draft should require an expiration check before dispensing, give the use window after preparation, and say what happens in a temperature excursion, when storage conditions are breached.
3. **Check the records.** Each dispensing is verified by the pharmacy with double-check procedures and logged against a subject ID, with quantity, lot number, date dispensed and expiration date. Return, reconciliation and destruction procedures should appear, plus an audit trail for regulatory inspection.
4. **Check who randomizes, if the trial is randomized.** The pharmacy is one option, alongside a central randomization service or an independent statistician. Randomization falls before the first dose and after consent and eligibility confirmation. Codes are sealed, securely stored and open only to authorized unblinded personnel.
5. **Check the blind, if the trial is blinded.** The draft says whether participants, investigators, outcome assessors and data analysts are blinded. Methods include masked labeling, identical packaging and a matching placebo that looks identical. Labels carry the randomization number and study ID, administration is the same in every arm, and procedures keep the blind intact for the whole study.